During a failure drill, a reliability engineer blocks the Claude apps gateway's access to AWS STS and is surprised that developers still get answers. The first Amazon Bedrock upstream uses `assume_role` (Claude Code v2.1.281 or later), which signs requests with temporary credentials from STS.

When STS refuses the call or can't be reached, the gateway does not fall back to that upstream's own credentials. It logs the STS error along with what to check, then tries the next upstream listed in `gateway.yaml`.

That explains the drill. The file lists a second upstream without `assume_role`, and that upstream served the requests with its own credentials. Such an upstream belongs in the list only if the team wants this outcome, so the engineer removes it if not.